**Q: I exported `TF_VAR_organization_id` in the pipeline but the Anthropic provider still has no organization. Isn't exporting it enough?**

The export fills a Terraform variable, so that variable has to be declared and then handed to the provider. On the Claude API, the Anthropic Terraform provider (in beta) requires `organization_id`, and the provider block is the only place that sets it:

```hcl
variable "organization_id" {
  type = string
}

provider "anthropic" {
  organization_id = var.organization_id
}
```

With both pieces present, the value of `TF_VAR_organization_id` reaches the provider through `var.organization_id`. The value is your organization's UUID, shown on the Claude Console's Organization settings page and by `ant auth status` after a login.